**Handing out MCP servers from the gateway**

*Is there a way to give a whole group the same MCP servers without each developer adding them by hand? We run a Claude apps gateway.*

Set `managedMcpServers` in the `cli` block of the managed policy that matches those developers, or in its `code` block if you use that key. Matching Claude Code clients get those remote MCP servers, `http` and `sse` only, alongside the servers developers add themselves.

You need Claude Code v2.1.259 or later on the gateway server and on clients; earlier clients ignore the key. At boot, the gateway checks each entry with the same rules Claude Code applies on the client. If an entry fails a check, the gateway refuses to start and names the entry.